Six tabs appear in the mockup for a fitness-coaching app's internal control panel: Team, Invitations, Keys, Rate Limits, Workspaces and Spend. The app runs on Claude Platform on AWS, and the developer wants to know which tabs can have live data behind them.

The Admin API, Anthropic's interface for managing an organization programmatically, is only partly available on that platform. Four groups of endpoints work: workspaces, external keys for customer-managed encryption keys (CMEK), telemetry destinations, and usage and cost analytics (beta). Workspaces and Spend can therefore be built.

Team, Invitations, Keys and Rate Limits cannot, since members, workspace members, invites, API keys and rate-limit reports are unavailable. The legacy usage and cost reports are missing too, so Spend uses `GET /v1/organizations/analytics/usage` and `GET /v1/organizations/analytics/cost`. Requests are signed with AWS credentials and go through Amazon's gateway.